The `brief-section-drafter` skill in the litigation-legal plugin of Anthropic's claude-for-legal repository says what Claude should do when it can't find the exact words of a record quote. It can paraphrase without quotation marks, with clear attribution and a tag, or it can mark a placeholder:

```
[verify against record — Tr. p. __]
[verify exact quote — record cite pending]
```

It must never fill the gap, because an invented quote, even one word, is a fabrication. The reviewer note has to flag every `[verify exact quote]` in the output.